**Q: I have a native handler method for session join. Where do I hook it to the Zoom SDK's callback?**

In the C++/CLI example from the Zoom plugin's SDK wrappers guide (Anthropic's knowledge-work-plugins repository), that hookup happens in `ZoomSDKManager::BindEvents()`, a method of the managed wrapper class. It uses `std::bind` to tie the `onSessionJoin` method of `NativeEventHandler`, an unmanaged singleton handler class, to the instance returned by `GetInst()`, and assigns the result to the `m_cbonSessionJoin` callback on the session service:

```cpp
void ZoomSDKManager::BindEvents() {
    // Use std::bind to connect native callbacks
    ZOOM_SDK::GetSessionService().m_cbonSessionJoin = 
        std::bind(&NativeEventHandler::onSessionJoin, &NativeEventHandler::GetInst());
}
```

From there, `onSessionJoin` forwards the status to the managed `ZoomSDKManager` wrapper.